Is a Bundle (a named set of access) attached through a rule that covers many Slack channels? Does the Enterprise Grid contain a workspace that isn't set up? The beta Claude Tag API, which only Claude Enterprise organizations can use, answers neither question: its targets show just channels and workspaces, and its lists skip such Grid workspaces. An administrator auditing Claude Tag checks both in claude.ai.